`ANTHROPIC_SESSION_ID` and `ANTHROPIC_WORK_ID` are set by the `ant beta:worker poll` poller for the script named in `--on-work`, which handles each claimed work item in self-hosted Claude Managed Agents (beta). `ANTHROPIC_SESSION_ID` is the session that the claimed work item represents, and `ANTHROPIC_WORK_ID` is the claimed work item. The poller also passes along `ANTHROPIC_ENVIRONMENT_ID` and `ANTHROPIC_ENVIRONMENT_KEY`, which you set on the worker host.

```bash
#!/bin/bash
echo "Work item $ANTHROPIC_WORK_ID for session $ANTHROPIC_SESSION_ID"
```